**Grades 3–5 in the ELA lesson skill: Transitional Comprehension**

Anthropic's `anthropics/k12-teacher-skills` repository contains `k12-lesson-plan-creation`, a skill that builds standards-aligned lesson plans. Its English language arts (ELA) reference, `references/ela.md`, labels grades 3–5 "Transitional Comprehension" and gives a typical arc, to be scaled to the teacher's request: Launch → Close Reading → Discussion → Vocabulary → Writing Task → Exit Ticket.

The Launch activates prior knowledge with one focused prompt and lets students grapple with the text fresh. Close Reading uses an anchor text, the central text of the lesson, at grade-level complexity with no leveling. Students read it first for gist and a second time with an assigned annotation purpose.

Discussion follows Think-Write-Pair-Share, so all students write before they speak. Questions move from general understanding to key details, then to vocabulary and structure, and finally to author's craft. The Vocabulary phase teaches 2 Tier 2 words in their text context, and students use those words in the writing task.

That task depends on the text, as in the frame "Using evidence from paragraphs ___ and ___, explain how the author shows…". Grades 3–4 write opinion, and grade 5 writes argument with evidence. The Exit Ticket that closes the lesson is one text-dependent question requiring inference or craft analysis.

Three rules are non-negotiable in this band. Every student gets the complex text, with access scaffolded through re-reading, discussion and vocabulary and never through an easier substitute. Questions are text-dependent only. Writing comes before speaking in every discussion.